**We generate long reports with Claude Haiku 4.5 and keep bumping into the 64K output ceiling. I'd like to stay on Haiku if I can. Any options?**

Move to Claude Haiku 5.5, whose alias is `claude-haiku-5-5`. It is Active and has a 128K maximum output, twice the 64K of Claude Haiku 4.5. The context window is larger too: 1M tokens on Claude Haiku 5.5, against 200K on Claude Haiku 4.5.

You can confirm the live figures through the Models API before you switch:

```bash
curl https://api.anthropic.com/v1/models/claude-haiku-5-5 \
  -H "x-api-key: $ANTHROPIC_API_KEY" \
  -H "anthropic-version: 2026-10-21"
```

In the response, `max_input_tokens` is the context window and `max_tokens` is the maximum output.